Deleting the stored credentials is the step in an MCP tunnel compromise response for Claude Enterprise that keeps a new install of the tunnel stack from using the old certificate authority (CA) again. The engineer who runs the stack does it for an archived tunnel. The commands have to use the install's own cluster context, its own name, and its own directory.